Fresh queries, in Agent Skills description testing, are realistic user prompts written after the best description has been selected. Their value is that they were never part of the optimization process: they did not guide revisions as the train set did, and they did not pick the winning iteration as the validation set did. Running them through the trigger eval script therefore gives an honest check on whether the skill's `description` generalizes to new phrasings.